**Exact handler signature, Go tool runner?**

*Claude Go SDK. Params, return types, and a minimal success return, please.*

A handler for the beta tool runner, the function given to `toolrunner.NewBetaToolFromJSONSchema`, accepts a `context.Context` followed by your own input struct. It returns an `anthropic.BetaToolResultBlockParamContentUnion` and an `error`. For a text result, set the union's `OfText` field to a pointer to an `anthropic.BetaTextBlockParam` holding the string in `Text`, and return `nil` as the error. `MyInput` below stands for your struct with `jsonschema:` tags.

```go
func(ctx context.Context, input MyInput) (anthropic.BetaToolResultBlockParamContentUnion, error) {
	return anthropic.BetaToolResultBlockParamContentUnion{
		OfText: &anthropic.BetaTextBlockParam{Text: "20°C, Sunny"},
	}, nil
}
```

Encode a number or a JSON object as a string before placing it in `Text`.